**A preference that keeps getting lost**

In the research channel of a small marketing agency, Oskar once told Claude mid-conversation that he likes brief answers with links. A week later, replies in his colleagues' threads are long and have no links, and he has started repeating the request in every message.

Claude Tag in Slack usually doesn't keep preferences that someone mentions in passing. To set behavior for the whole channel, Oskar has to tell Claude explicitly to save the rule:

```text
@Claude remember for this channel: keep replies short, and always include a link to the source.
```

The words "remember for this channel" are the explicit instruction to save. A rule set this way covers every thread in the channel, including other people's, so Oskar should word it as something the whole team wants. He can swap in any other preference after the colon.